**What could a malicious script do with my agent's key?**

*Say my agent gets fooled into running somebody's script. Realistically, what happens to the key it works with, and what do I set up to contain that?*

Code running in the Claude Managed Agents (beta) sandbox can use a credential. A script the agent was tricked into running could send the agent's key to an outside host, or it could use the key directly, for example to read every customer's orders.

Three controls target this risk: credentials in vaults, which keep the secret outside the sandbox; limited networking; and approvals for risky actions. None of them narrows what the key itself is permitted to do. Limit the key's permissions at the service that issued it.